The `strict` flag enables strict tool use for a single tool in a Messages API request. On Claude Sonnet 5.6, set `strict: true` selectively, on just the tools that need it, such as a tool that you previously called through forced tool use. Three toolsets don't accept the flag at all: MCP, computer use and browser use. Leave it off those entries when they appear in your list of tools.